Kenji maintains an MCP server whose tool reviews actions before Claude Code takes them. The tool replies with the word "ok" when it approves. After he tightened the setup so that a disconnected server stops the work, approved tool calls began getting blocked too.

His setup is an `mcp_tool` hook, a hook that calls an MCP tool, placed on `PreToolUse` with `"onFailure": "block"`, which on this hook type requires Claude Code v2.1.328 or later. Such a hook fails when its server isn't connected or its tool returns an error. With `"block"` set on an event such as `PreToolUse` or `UserPromptSubmit`, a non-empty answer also counts as a failure, unless it's `{}` or JSON that sets a hook output field other than `reason`.

A plain "ok" fails that test, and so does JSON holding only `reason`. Kenji changes the tool to return an empty answer or `{}` when it has no objection.